# Annotated request log: one customer, from approval to month eleven

This example log follows a single `billing:attribution offline_access` connection in Claude Platform OAuth, a Beta Service that might not be suitable for production use.

**Day 1, 09:00.** The app makes a pushed authorization request (PAR) and gets a `request_uri`. It works once and lasts 10 minutes.

**Day 1, 09:03.** The customer approves, and the browser returns with a `code`. That code is single use too, with 5 minutes to live.

**Day 1, 09:04.** The app posts this to `https://auth.claude.com/v1/oauth/token`:

```json
{
  "grant_type": "authorization_code",
  "code": "<code>",
  "redirect_uri": "https://app.example.com/callback",
  "code_verifier": "<PKCE verifier>",
  "client_id": "<client ID>",
  "client_assertion_type": "urn:ietf:params:oauth:client-assertion-type:jwt-bearer",
  "client_assertion": "<JWT>"
}
```

The `redirect_uri` is identical to the one in the authorization request, as required. The response contains `connection_id` `ocon_01HV9Z`, and the app saves it now because no refresh will return it. The refresh token's limit of up to 1 year starts at this exchange.

**Day 1, 09:55.** First refresh, at the same endpoint: `grant_type` is `refresh_token`, the body holds the current `refresh_token` and the three client authentication parameters, and `scope` is absent because a billing refresh must not send it. The response brings a new refresh token. The old one is spent.

**Month 11.** Many refreshes later, `refresh_token_expires_in` shows only weeks remaining. Each refresh replaced the token without moving the deadline set on day 1. The app schedules from `refresh_token_expires_in` and `expires_in` in the latest response, since those values take priority over the general lifetimes.

**Month 11, later.** The customer leaves. The app sends the ID saved on day 1 as `connection_id` to the revocation endpoint, which ends that connection.